**Web fetch changes in C#, September to October 2026**

Three releases of the Anthropic C# SDK changed web fetch. On 2026-09-10, release 12.47.0 gave the `web_fetch` tool a new error code, `content_too_large`. On 2026-09-15, release 12.48.0 gave the web fetch tool `url_sources`. Managed Agents users had to wait longer for that setting: their `web_fetch` tool config received `url_sources` on 2026-10-07, in release 12.54.0.